**Q: Promptfoo eval of my Claude summaries finished. How do I look at the results without writing plotting code?**

Run this command:

```
npx promptfoo@latest view
```

It lets you view the results in a dynamic way. Promptfoo is the open source LLM evaluation toolkit that the Claude Cookbook's guide "Summarization with Claude" uses to evaluate summary quality. The order matters: you need to have run an evaluation and created some results first, and then you use the `view` command to see them. The guide presents this command as an additional option alongside its notebook analysis, where the results are loaded in Python with pandas and charted with matplotlib and seaborn.